# Configuration review: a Windows policy change for Claude Desktop

**Proposed change.** An administrator wants Windows devices that use the Enterprise Admin Console to accept Claude Desktop sign-in from two Claude organizations only. The existing managed profile lives in machine policy (`HKLM`) and sets only app-behavior keys.

```text
Hive: HKCU
forceLoginOrgUUID            = {ID-1},{ID-2}
disableDeploymentModeChooser = true
```

**Comment 1: wrong hive.** Claude Desktop ignores user policy (`HKCU`) whenever `HKLM` holds any value, so these entries would have no effect. Put `forceLoginOrgUUID` alongside the profile's other keys, as a String value (`REG_SZ`).

**Comment 2: wrong format.** Several organizations are written as a JSON array inside one string. A lone ID would be entered bare, with neither braces nor quotation marks. The format matters because a value that the app can't read, or one that lists only other organizations' IDs, makes Claude Desktop use the profile alone while the console's settings stop applying. Recovery means correcting the value, restarting the app and, if the settings don't come back, having the user sign in to the organization again.

**Comment 3: remove the second key.** With `disableDeploymentModeChooser` set to `true`, this profile would become the whole configuration and the devices would stop using the admin console. Setting `deploymentMode` to `3p` or `1p` would do the same. Adding `forceLoginOrgUUID` to an app-behavior-only profile also changes which settings apply, so review that effect before rollout.

**Revised change,** for Claude Desktop 2.37337.0 or later:

```text
Hive: HKLM
Type: REG_SZ
forceLoginOrgUUID = ["ID-1","ID-2"]
```